Short name or long path? The engineer behind a film-subtitle translation tool has a key in Google Cloud KMS and isn't sure how to identify it when telling Claude Platform to use it.

The long path is correct. When the Admin API registers a Google Cloud KMS key as the external key for a customer-managed encryption key (CMEK), `key_name` takes the full key resource name, which starts with `projects/`. In the Python SDK:

```python
import anthropic

client = anthropic.Anthropic()

external_key = client.organization.external_keys.create(
    display_name="subtitle-tool",
    geo="us",
    provider_config={
        "type": "gcp",
        "key_name": "projects/<your-project-id>/locations/<region>/keyRings/<your-keyring-name>/cryptoKeys/<your-key-name>",
    },
)
```

The call requires an access token with the `org:admin` scope in `ANTHROPIC_AUTH_TOKEN`, with `ANTHROPIC_API_KEY` unset. Validation and attachment to a workspace come next. It applies to Claude Platform; Claude Models on Google Cloud (Anthropic managed), Claude Enterprise, and Claude Platform on AWS use separate CMEK setup steps.